**What can't the EFS maintenance role do? It looks like the broadest of the bunch.**

It can't permanently delete object versions or list them: the policy `anthropic-maintenance` has neither `s3:DeleteObjectVersion` nor `s3:ListBucketVersions`. In a customer-held S3 bucket for Enterprise Frontier Safeguards (EFS) on Claude Platform, its deletes are soft deletes through `s3:DeleteObject`.

Under `slab/`, `media/`, `slab-manifest/` and their `safeguards-data/` counterparts, it can also get and put objects, and abort or list parts of multipart uploads. It reads the bucket configuration, and it uses `kms:GenerateDataKey` and `kms:Decrypt` only through S3. One grant, `s3:ListBucketMultipartUploads`, was not called by Anthropic when the Terraform file was written. It is there so that a later use needs no update.